**Do I have to run Jackson over Claude's reply myself in Java, and does my schema class need getters?**

Neither step is required with structured outputs, where Claude answers in JSON matching your class. A simple class with public fields works as the schema:

```java
static class ContactInfo {
    public String plan_interest;
    public boolean demo_requested;
}
```

Once you pass it to `outputConfig()`, the Claude Java SDK's `client.messages().create(params)` returns a `StructuredMessage<ContactInfo>`. The typed object sits inside the content blocks, so you stream through them to reach it:

```java
ContactInfo contact = response.content().stream()
    .flatMap(block -> block.text().stream())
    .findFirst().orElseThrow().text();
```

This takes the first text block and calls its `.text()`, which yields a `ContactInfo` whose fields you can read directly. Keep the class top-level or `static` nested.